**Two-row loops, chained formatters and formula placement in Carbone**

Someone building a template in Carbone, a declarative templating language, may need to declare a loop over two rows, chain formatters, show or hide a block depending on a condition, or decide where a spreadsheet formula goes. The work may also involve aggregation functions, which the Claude plugin marketplace listing classes as an enterprise feature. That listing states that each of these techniques is covered by the Carbone Skill, the official Carbone templating reference for Claude.